**Q: I maintain our team's repo config for Claude Code. I can put `CLAUDE_CODE_DISABLE_ATTACHMENTS` in the project's `.claude/settings.json` so it applies to everyone, can't I?**

Not from Claude Code 2.1.290 onward. That release changed `CLAUDE_CODE_DISABLE_ATTACHMENTS` so that a repository's settings files can no longer set it. The restriction covers both `.claude/settings.json` and `.claude/settings.local.json`, so moving the entry to the local file does not help.

Three places can still set it: the shell, user settings and managed settings. If your repository relied on either of those two files for this setting, move it to one of those three.